**Our escalated bug just stopped happening on its own overnight. Since nothing needs fixing now, I can drop the escalation and skip the write-up on why it happened, right?**

Only the first half of that holds under the customer-escalation skill in Anthropic's customer-support plugin. An issue that resolves itself is one of the skill's accepted reasons to de-escalate, meaning to take the issue back out of escalated status, so you can drop the escalation. The write-up is still expected, however. The skill's wording for this trigger is "The issue resolves itself (but still document root cause)," so the cause should be recorded even though the symptom has disappeared.